A finished legal response template records when to use it, when not to, its variables, its subject line and body, follow-up actions and notes, under these markdown headings:

```markdown
### Use When
### Do NOT Use When (Escalation Triggers)
### Variables
| Variable | Description | Example |
|---|---|---|
### Subject Line
### Body
### Follow-Up Actions
### Notes
```

Above them sit the template name, category, version, last reviewed date and approver. This layout is the Template Format defined in the legal-response skill (`/legal-response`) of Anthropic's Legal Productivity Plugin.